**What actually breaks when I archive a workspace? One nightly job uses a workspace key, another uses an org-scoped key.**

Both jobs lose that workspace. Within seconds of archiving a Claude Platform workspace, every Developer API key created for it is archived, and keys scoped to the organization can no longer act in it. The action can't be undone, so move those jobs first.

What survives: the workspace is deactivated, but its historical data stays available for reporting, and the Admin API still lists its keys, marked as archived. In the Console, use **More actions** > **Archive workspace**. With Admin API credentials, the Python SDK equivalent is:

```python
client = anthropic.Anthropic()

workspace = client.organization.workspaces.archive("wrkspc_01JwQvzr7rXLA5AGx3HKfFUJ")
```